An IT director at a telehealth company plans to bring Claude into the company's Slack, then learns that it isn't offered in the Claude organization his developers already use. That organization has the HIPAA configuration applied to Claude Code (local mode) and Cowork (local mode).

Claude Tag, the Claude app that works in Slack channels, isn't available in a Claude organization that has any of these:

- Zero Data Retention (ZDR)
- Customer-managed encryption keys
- The HIPAA configuration applied to Claude Code (local mode) and Cowork (local mode)

One item from the list is enough to make it unavailable. His route forward is to ask his account team about creating a separate Claude organization without those policies, and to connect the Slack workspace to that separate organization instead. Claude Tag remains outside Anthropic's Business Associate Agreement, so protected health information must stay out of its reach.